**Saw the term "prefilling" in an older Claude API codebase I inherited. What is it, and is it safe to assume it works on every model?**

Prefilling means that you write the beginning of the `Assistant` turn yourself, in the format you want the answer to take. On models that support it, this does two things: it bypasses Claude's friendly preamble, and it enforces your structure. For an XML report, the prefilled text might be the opening `<report>` tag.

Don't assume it works everywhere. Prefilling is not supported on Claude 4.6 and later models or on Claude Mythos Preview. Check which model the codebase calls. For those models, control the format with structured outputs where the model supports it, or with system prompt instructions.